Support for `input_examples`, the Claude API field holding sample inputs that show Claude how to call a tool, covers two kinds of tools: user-defined tools and Anthropic-defined client tools. The field does not work on server tools. It also does not work on the computer use toolset or the browser use toolset.